**Timeline of a virtual microphone in the Zoom Video SDK for Linux**

A virtual mic is a class implementing `IZoomVideoSDKVirtualAudioMic` that lets a C++ program send its own audio into a session. The stages below follow the examples in the video-sdk skill of the partner-built Zoom plugin (anthropics/knowledge-work-plugins).

**Before the join.** Assign the mic to `session_context.virtualAudioMic`, set `audioOption.connect = true` and `audioOption.mute = false`, and, if you also inject video, set `session_context.externalVideoSource`. All of this has to happen ahead of `joinSession(session_context)`.

**Initialization.** `onMicInitialize` receives an `IZoomVideoSDKAudioSender*`. The class stores this pointer because it needs it for sending.

**Sending.** PCM audio goes out from `onMicStartSend`. The general form of the call is `audio_sender_->Send(data, len, sampleRate)`, and the plugin's injection example passes 32000 as the sample rate:

```cpp
void onMicInitialize(IZoomVideoSDKAudioSender* sender) override {
    sender_ = sender;
}

void onMicStartSend() override {
    // Load PCM audio and send
    char* audioData = LoadPCMAudio();
    sender_->Send(audioData, length, 32000);
}
```

A virtual video source has a parallel moment. From its start-send callback it calls `video_sender_->sendVideoFrame(y, u, v, w, h, 0, rotation)`.

**Stopping.** `onMicStopSend` is the callback for the end of sending. The headless example implements it with an empty body.

**Teardown.** In `onMicUninitialized`, the headless example clears the stored pointer:

```cpp
void onMicStopSend() override {}
void onMicUninitialized() override { sender_ = nullptr; }
```

That brings the headless example's mic to four implemented callbacks: `onMicInitialize`, `onMicStartSend`, `onMicStopSend` and `onMicUninitialized`.